**Prompt cache hits collapsed after I wrote bookkeeping code that refreshes `remaining` each turn. Surely the client has to maintain that number?**

It doesn't have to, and that bookkeeping is what breaks your cache. With Claude task budgets (Messages API beta, header `task-budgets-2026-03-13`), each changed `task_budget.remaining` value invalidates any cached prompt prefix that contains it. The server already runs the countdown, so set the budget once on the initial request, leave the value unchanged, and let the model self-regulate.

If you resend the full history every time, omit `remaining`. It matters when your own code compacts or rewrites the history: pass it on every request from then on, but update the figure only when you replace history, never per request.